**Q: If I type `/tui fullscreen` in Claude Code, does it just flip a display option on the fly?**

It does more than that. The `/tui` command changes Claude Code's renderer, and a renderer change restarts the Claude Code process. That applies in both directions: `/tui fullscreen` to go to fullscreen rendering and `/tui default` to come back.

Because a restart is involved, Claude Code sometimes declines to do it, for example while background work is running or when the session has restrictions that a restart can't carry over. In that case the renderer stays the same and nothing is saved, so the choice isn't recorded for later sessions either. The message Claude Code shows tells you which cause applies.